**Our batch pipeline mixes Opus, Sonnet and Haiku versions. Which ones can return 300k tokens the way Claude Sonnet 5 does?**

On the Message Batches API, with the `output-300k-2026-03-24` beta header, these models are listed as supporting up to 300k output tokens:

- **Opus:** Claude Opus 5.5, Claude Opus 5, Claude Opus 4.8, Claude Opus 4.7, Claude Opus 4.6
- **Sonnet:** Claude Sonnet 5.5, Claude Sonnet 5, Claude Sonnet 4.6
- **Haiku:** Claude Haiku 5.5

Compare the versions in your pipeline against that list carefully. Claude Opus 5.6, Claude Sonnet 5.6, and Claude Fable 5.2 do not appear on it. The larger limit is in beta and applies to batch requests; on the synchronous Messages API, Claude Sonnet 5 stops at 128K output tokens.